Registrations for a New York event rose overnight from 105 to more than 400, according to Anthropic's case study on the cybersecurity company Cyera. Ahead of the event, the marketing team had pulled every tri-state contact and opportunity from Salesforce, assembled a target list of 3,500 people, and contacted each salesperson along with their manager. The team, whose yearly calendar exceeds 1,000 events ranging from CISO dinners to DataSecAI gatherings, did this work with Claude Cowork.